**The satellite link came back, the history didn't**

Aboard a cruise ship, the provisioning officer's app follows an agent planning supply orders for each port. The link drops for twenty minutes. After reconnecting, the app has no idea that one planning job ended and another began.

The jobs are workflow runs in Claude Managed Agents (beta), each an execution of an agent-written program that runs many agents. The session's event stream doesn't replay: a new connection delivers only events emitted after it opened. No endpoint lists runs either.

The app recovers by listing the session's past events with a `types` filter, one entry per event type, such as `workflow_run.created` and `workflow_run.status_ended`. Results come in pages. Pass each response's `next_page` as `page` (`--page` in the CLI, `Page` in C# and Go), and repeat until `next_page` is `null` or missing. Replaying those events rebuilds each run's state.